Foundation Scoping is the budget-focused part of the Litera connector for Claude. Users can find budgets and then review their summaries, details, categories, and spend against budget. It also looks up clients, matters, and scoping codes. Like the connector's other Foundation tools, Foundation Scoping requires the matching Litera Foundation product.